A hotel manager wants art for the lobby and is deciding how to phrase her request to Claude. She does not know whether she will get a single image or a set, or what level of finish is being aimed for.

The canvas-design skill in Anthropic's anthropics/skills repository sets defaults for both. Claude is told to aim for museum or magazine quality work, using the design philosophy it wrote earlier as the foundation. The output is one single page, highly visual, design-forward PDF or PNG, unless the user asks for more pages. The skill also says to generally use repeating patterns and perfect shapes.

If the manager wants several pieces for a corridor, she has to ask for more pages. Without that request, the instructions call for one.